**Q: With Claude's `content_block_location` citations, can the quoted text be just part of a block? I'm also worried that long quotes inflate my token counts, so should I strip them before the next turn?**

The quote always consists of whole blocks. In the Messages API, the `cited_text` of a `content_block_location` citation equals `content[start_block_index:end_block_index]` joined together, where `content` is the cited source's array of blocks. The text block is the minimal citable unit, so `cited_text` is never a substring of a single block.

You don't need to strip it to save tokens. This `cited_text` is not counted toward output tokens, and it is not counted toward input tokens when you send it back in subsequent turns.